A developer who bills marketing agencies per token for a copywriting tool sees failed turns in the logs. She wonders whether to charge for them and whether the stored conversation was damaged.

Her tool uses Message Threads, a beta of the Claude Messages API (header `message-threads-2026-08-12`) that keeps conversations server-side so each request sends only new messages. Five thread errors come before the model runs: the 404 `thread_not_found`, and the 400s `thread_fingerprint_mismatch`, `thread_already_continued`, `thread_continue_in_flight` and `thread_unsupported_request`. In each case no tokens are used and the thread is unchanged.

Her metering code can therefore record zero tokens for a request that ends with one of these `error_code` values. Recovery needs no cleanup of a half-written turn. After `thread_fingerprint_mismatch`, for example, she restores the fixed fields and sends the continue request again. A successful replay afterward is a separate request that runs the model.